A long migration agent is porting a podcast app's backend, and the GitHub credential it was given is about to expire. The developer assumes that he has to kill the run and start over with the new credential.

Claude Managed Agents (beta) lets him swap it in place. A repository mounted as a `github_repository` session resource carries an `authorization_token`, a GitHub Personal Access Token, and that token can be rotated on a running session. The update call needs the resource's `id`, which is returned at session creation and also by `resources.list()`.

In TypeScript, with `resourceId` holding that `id` and `newToken` the replacement:

```ts
await client.beta.sessions.resources.update(resourceId, {
  session_id: session.id,
  authorization_token: newToken,
});
```

The set of mounted repositories stays fixed for the session's lifetime. Changing that set still takes a new session.